**Uploads and downloads in a browser agent: which option applies**

A web task that attaches a file to a form or downloads a report raises two configuration questions: what the upload roots are, and whether download paths are exposed. Claude's beta SDK browser toolset answers both through one constructor option, fixed once the instance exists. A computer toolset instance has no such setting. Python code passes it as `file_policy`, and TypeScript code passes it as `filePolicy`.